Thousands of restaurants use a menu-translation service that runs on the Claude API. The operator plans to register each restaurant with Anthropic separately and wonders whether that will raise the price of requests or start sending charges to the restaurants.

Registering them means creating user profiles, the Claude Platform feature that lets Anthropic tell one end customer's requests apart from the operator's and from other customers'. On their own, user profiles don't change billing or pricing. The operator can create one for each restaurant with `POST /v1/user_profiles` and send its `uprof_` ID on that restaurant's requests without altering either.

There is one connection to billing. If the operator uses Linked billing, a user profile is also how it identifies the customer to bill, so a restaurant's profile would serve that second purpose.